**`OfUserInterrupt` on `BetaManagedAgentsEventParamsUnion`**

`OfUserInterrupt` is the union field that selects a user interrupt event in Claude Go SDK v2 (API version `2026-10-21`). Set it to a pointer to the empty struct:

```go
anthropic.BetaManagedAgentsEventParamsUnion{
	OfUserInterrupt: &anthropic.BetaManagedAgentsUserInterruptEventParams{},
}
```

This replaces the removed constructor `BetaManagedAgentsEventParamsOfUserInterrupt`, whose only argument was `type_`. Three more beta constructors went away for the same reason and are replaced the same way: `BetaManagedAgentsCredentialNetworkingParamsOfUnrestricted`, `BetaOutputBehaviorParamOfCreateNew`, and `BetaManagedAgentsMultiagentRosterEntryParamsOfBetaManagedAgentsMultiagentSelfs`.